**The `book_flight` self-correction example in SEP-1303**

`book_flight` is the example tool in Model Context Protocol (MCP) proposal SEP-1303 (created 2025-08-05, status Final, kept as a historical record). The model first calls it with `departureDate: "12/12/2024"`, a past date. The server replies with a Tool Execution Error, a tool result with `"isError": true`, whose text reads "Dates must be in the future. Current date is 08/08/2025". That message gives both the rule and the current date, and the example's model sends a corrected request:

```typescript
request: {
  method: "tools/call",
  params: {
    name: "book_flight",
    arguments: {
      departureDate: "12/12/2025"  // Future date
    }
  }
}
```